Every quarter, a laundry-pickup service rotates which engineer holds full control of its Claude Console organization, and the team wants an unattended job with an API key to do the swap.

By default, an API key can't manage admins through the Admin API, meaning it can't invite an admin, grant the admin role, or change or remove an admin. An admin can make an exception by turning on **Allow API keys to perform sensitive actions** on the Security page in the Claude Console. With that on, a personal key or service account key still qualifies only if its linked account is an admin.

The exception has a cost: someone who finds a leaked key can perform sensitive actions too. They could use a Console Admin API key to invite themselves as an admin, and deleting the key wouldn't remove them. Turn the setting off once nothing needs it.